**How a Claude Tag project-tracking prompt works**

A Claude Tag project-tracking prompt is an ordinary Slack message addressed to `@Claude`. The user pastes it into the project channel. Claude then reads the channel's history, along with any trackers connected to that channel, and works on the request. Progress updates and the final result both appear in the thread of the message that made the request.